**Q: My Zoom Video SDK bot on Linux has a worker thread that checks our server every few seconds, and I'd like it to push whatever it finds to the other participants. What's the safe way to send from there?**

A: Call `CommandHandler::SendToAllFromBackground()`, as the Zoom plugin's command channel example does. It is meant for a polling thread, an HTTP handler or any other non-main thread. SDK calls must be made from the GLib main thread, and this method is thread-safe because it uses `g_idle_add()` internally to schedule the send there. The example's polling thread fetches data, sends it only if it is non-empty, and sleeps 3 seconds on each loop:

```cpp
void pollingThread(CommandHandler* cmdHandler) {
    while (running) {
        std::string data = fetchDataFromServer();
        if (!data.empty()) {
            // Thread-safe — schedules on GLib main thread
            cmdHandler->SendToAllFromBackground(data);
        }
        std::this_thread::sleep_for(std::chrono::seconds(3));
    }
}
```